An accumulator helper ships in every SDK that supports Claude Managed Agents event deltas, the beta feature for live previews of response text. The helper does the bookkeeping for the content block `index` (`Index` in C# and Go). When custom bookkeeping is needed, a manual pattern works in any language: keep preview text in a temporary map keyed by `(event_id, index)`, regard the buffered event as the record, and reconcile the two for each model request.